**Q: Comparing Claude Fable 5.2 with Claude Opus 5.6. Do they handle effort the same way?**

Mostly, with one difference in defaults. Both models support all five effort levels (`low`, `medium`, `high`, `xhigh`, `max`), and both keep adaptive thinking always on. That makes effort your main lever on either one for how deeply the model thinks and what a request costs.

They part ways when you leave effort unset in the Messages API. Claude Fable 5.2, aimed at demanding reasoning and long-horizon agentic work, defaults to `high`. Claude Opus 5.6, aimed at long-running agentic coding and knowledge work, defaults to `medium`. A side-by-side test that omits `output_config.effort` therefore runs the two models at different levels.